**One-time fix or standing rule for a reconciliation gap**

A user looking at a reconciliation gap in the TRES Finance plugin's HTML dashboard has two routes per row: a one-time plug or a gap-fill rule. Each route is a button that copies a prompt ready to paste into the Claude chat. The one-time plug belongs to the blue-outlined button labeled "↳ Plug", while the gap-fill rule belongs to the purple-outlined "⟳ Auto-fill". Both sit side by side in the Actions column of the dashboard that the tres-recon-gaps skill generates.